A nonprofit treasurer hands out a printed annual report and wants every sheet to show a label at the top and "Page 3 of 12" style numbering at the bottom. The `docx` JavaScript library sets headers and footers per section, each under a `default` key. The `docx-js.md` tutorial in the resume-generator demo of anthropics/claude-agent-sdk-demos places this inside a section object:

```javascript
headers: {
  default: new Header({ children: [new Paragraph({
    alignment: AlignmentType.RIGHT,
    children: [new TextRun("Header Text")]
  })] })
},
footers: {
  default: new Footer({ children: [new Paragraph({
    alignment: AlignmentType.CENTER,
    children: [new TextRun("Page "), new TextRun({ children: [PageNumber.CURRENT] }), new TextRun(" of "), new TextRun({ children: [PageNumber.TOTAL_PAGES] })]
  })] })
},
```

`PageNumber.CURRENT` supplies the current page and `PageNumber.TOTAL_PAGES` the total, each inside its own `TextRun`'s `children`, with plain text runs providing the words between them.